**Meridian Connector for QuickBooks: an overview**

Meridian Connector for QuickBooks is a plugin listed on the Claude marketplace. Its purpose is to let a user make changes to QuickBooks Online, often shortened to QBO, from within Claude. The listing says that the connector lets Claude securely read from and write to QuickBooks Online, so Claude can both look at the books and alter them.

The connector is not limited to one set of books. Multiple QuickBooks Online companies can be connected to the same agent, an arrangement that the listing calls "great for booking intercompany JEs". A JE is a journal entry, and an intercompany journal entry records activity between related companies. Access is set company by company: for each one, the user chooses either read-only or read-write access, independently of the choice made for any other connected company.

On the writing side, Claude can use the connector to create arbitrary QuickBooks transactions, journal entries among them. Work can also be done in volume, since the connector supports bulk-creating invoices and importing credit card transactions.

One anecdote in the listing involves two companies at once. Its author, writing in the first person, said that the craziest use case they tried was "Clone the contents of QBO A into QBO B", and reported that it worked. That result is the author's own account of something they attempted with the connector.